Six steps carry a sell-side buyer search from the company being sold to finished deliverables. The work opens with understanding the target, moves on to finding strategic buyers and then financial sponsors, and continues by ranking those buyers in tiers. Contact mapping follows, and producing the output closes the sequence. This order is the workflow of buyer-list, a skill in the Investment Banking plugin that Anthropic publishes in the GitHub repository anthropics/financial-services.